A startup that turns plain-English questions into SQL must lower its cost per query and will accept a small drop in quality to get there. The founder wants to stay with a single Claude model and needs to know which dials exist and which to turn first.

Five levers set where one model sits between cost and intelligence on Claude Platform:

1. model choice
2. effort
3. re-running failures at a higher setting
4. budgets and caps
5. an elapsed-time clock

The starting point depends on the model in use. If it has a newer version, test the upgrade first, on the startup's own queries, because a newer model can raise or lower cost per task. In Anthropic's coding tests, most upgrades cost less per solved task. If no newer version exists, begin with an effort sweep: run the same tasks on the current model at different effort levels and compare the results.